**Case Study: Why Research Synthesis Suits Shared State**

Anthropic's post "Multi-agent coordination patterns" (April 10, 2026) uses an example research synthesis system to explain shared state, a pattern in which autonomous agents read from and write to a common database, file system or document with no central coordinator.

Four agents investigate different aspects of one complex question. One explores academic literature, a second analyzes industry reports, a third examines patent filings and a fourth monitors news coverage. In this pattern, work typically opens with an initialization step that places a question or dataset in the store, and it closes once a termination condition is met.

Suppose the academic literature agent discovers a key researcher whose company deserves a closer look. That finding goes straight into the store, where the industry agent sees it immediately, with no wait for a coordinator to route it. As agents build on one another's work, the store becomes an evolving knowledge base.

Agent teams, in which a coordinator spawns persistent workers that operate independently, also rely on autonomous agents. Anthropic separates the two patterns by asking whether agents need each other's findings. Agent teams fit separate partitions that do not interact, such as a codebase migration where each teammate handles one service and the coordinator combines results at the end. Shared state fits collaborative work where findings should flow between agents in real time, which describes the research system.

Behind this choice is context-centric decomposition, Anthropic's principle of dividing work by the context each agent needs instead of by the type of work it does. The principle applies to pattern selection because the patterns differ in how they manage context boundaries and information flow.